**Q: When a request doesn't name an inference geo, what decides which one it gets? I manage the workspace with `anthropic_beta_workspace`.**

A: The setting is `data_residency.default_inference_geo`. In the Anthropic Terraform provider's `anthropic_beta_workspace` resource, it is the inference geo applied when requests omit the parameter. The available values are "global" and "us", and it defaults to 'global' if omitted.

One constraint ties it to `allowed_inference_geos`, the list of permitted geos: the default must be a member of that list, unless the list is `"unrestricted"`. This pair satisfies the rule:

```terraform
data_residency = {
  allowed_inference_geos = ["us"]
  default_inference_geo  = "us"
}
```

Taking `default_inference_geo` out of the configuration keeps the current value.